# Worked example: one plugin, two RBAC groups

An administrator wants to compare how two RBAC (role-based access control) groups used a plugin named `release-notes` on 5 May 2026. The Claude API request, with `{group_a}` and `{group_b}` standing in for the group ids, is:

```http
GET /v1/organizations/analytics/plugins?date=2026-05-05&filter[]=plugin_name:release-notes&filter[]=rbac_group_id:{group_a}&filter[]=rbac_group_id:{group_b}&group_by[]=rbac_group_id
```

**Reading the filters.** Each `filter[]` entry has the form `dimension:value`. The two `rbac_group_id` entries share a dimension, so they combine with OR. The `plugin_name` entry is a different dimension, so it combines with them using AND. The endpoint accepts `plugin_name`, `product`, `rbac_group_id` and `user_id` as filter dimensions, allows at most 100 entries, and answers an unsupported dimension with 400.

**Supplying the values.** `plugin_name` ignores case, so `Release-Notes` matches as well. A group can be given as its tagged id (`rbac_group_...`, the form emitted in responses and by the spend-limits API) or as a bare group UUID. To narrow further to one person, a `user_id` filter takes the tagged `user_...` id from responses.

**Reading the grouped rows.** `group_by[]=rbac_group_id` adds the group value to each row as an extra field; `product` and `user_id` are the other two grouping dimensions.

**Why the rows may not add up.** Attribution is by time of usage: a user matches a group if they held it at any point during the covered UTC day. Suppose one member moved from the first group to the second at noon UTC. That member is attributed to both groups for 5 May. The grouped rows are not an exclusive partition, and their sum can exceed the organization-level total.